**Committing `Read` deny rules to `.claude/settings.json`**

`.claude/settings.json` is the Claude Code project settings file, and committing `Read` deny rules to it blocks the matched files for everyone working in the repository. These rules go in `permissions.deny` and stop Claude from opening matching paths. Placement follows the launch directory. Use the file at the repository root if you start Claude there. If you start from subdirectories, use each package's `.claude/` folder, because this file is not inherited from parent directories.